**Thirty log files in, three lines out**

Suppose Claude must find which of thirty log files contain a certain error. A script can fetch each file through a tool, test it with an ordinary loop and condition, and output the three matching names. None of the thirty file bodies enters Claude's context; Claude receives the script's final output and nothing more. In the Claude API, this handling of tool results by code in the code execution container is called programmatic tool calling.